Someone who needs a picture from their MegaScenes library made larger for print, for a wallpaper or for a 4K screen can find a plugin for that job in the Claude marketplace. The listing describes enlarging the image to 2x or 4x while also enhancing and sharpening it. The plugin that does this work on MegaScenes library images is called Image Upscaler.